Field technicians dictate notes into a solar-panel inspection app one fragment at a time, then ask Claude for a write-up. Assuming that roles must strictly alternate, the developer slips a fake "OK" reply from the assistant between each pair of fragments.

Those filler replies are unnecessary. The Claude API accepts consecutive messages with the same role in the `messages` array and combines them into a single turn. The fragments can go in exactly as they were captured, as in this call from the TypeScript SDK (`@anthropic-ai/sdk`):

```typescript
const response = await client.messages.create({
  model: "claude-opus-5-6",
  max_tokens: 16000,
  messages: [
    { role: "user", content: "Panel 3 has a cracked corner." },
    { role: "user", content: "Inverter light is green." },
    { role: "user", content: "Turn these notes into a short report." },
  ],
});
```

The three entries become one user turn. One ordering rule still applies: the first message in the array must have the role `user`.